**We restrict our GitHub Enterprise Cloud org by IP. I enabled allow list inheritance for installed GitHub Apps, so the Claude GitHub App should be fully covered, right?**

Only partly. Inheritance covers the requests the Claude GitHub App makes as an installation. It doesn't cover the requests the app makes on your users' behalf.

Claude Code cloud sessions in Anthropic-hosted environments and Code Review connect from Anthropic-managed infrastructure, so an IP-restricted GitHub Enterprise Cloud organization needs two things:

1. IP allow list inheritance for installed GitHub Apps, enabled.
2. An allow list entry for Anthropic's outbound IP addresses.

You've done the first. Keep it on and add the allow list entry as well.